# How to keep a local list of vault credentials current

An application built on Claude Managed Agents can follow its vaults and the credentials inside them through webhooks, which are in beta under the header `managed-agents-2026-04-01`.

1. **Subscribe to the seven vault events.** Three concern the vault: `vault.created`, `vault.archived` and `vault.deleted`. Four concern credentials: `vault_credential.created`, `vault_credential.archived`, `vault_credential.deleted` and `vault_credential.refresh_failed`.

2. **Fetch before you store.** A delivery identifies the event by `type` and `id` and omits the object. Issue a `GET` for the vault or credential and save what comes back. Deliveries are built this way so that they stay small and so that a retry never carries outdated contents.

3. **Skip the fetch for deletions.** On `vault.deleted` or `vault_credential.deleted`, the object is gone. Remove your local record on the strength of the event. Apply the same rule to `session.deleted`, `agent.deleted`, `deployment.deleted` and `environment.deleted` if your endpoint receives them.

4. **Expect per-credential events from vault operations.** Archiving a vault that holds three credentials yields `vault.archived` plus three `vault_credential.archived` events. Deleting it yields `vault.deleted` plus three `vault_credential.deleted` events. A credential event can therefore come from a direct action or from an action on its vault.

5. **Flag refresh failures.** `vault_credential.refresh_failed` applies to `mcp_oauth` credentials. It fires when the refresh token is invalid or the OAuth server returns an irrecoverable error.

This Python helper takes a verified, parsed event and picks the action:

```python
FINAL = {"vault.deleted", "vault_credential.deleted"}

def action(event):
    kind = event["data"]["type"]
    if kind in FINAL:
        return "drop local record"
    if kind == "vault_credential.refresh_failed":
        return "fetch and flag"
    return "fetch and store"
```